The Kiteworks MCP Server has a key feature named User Information, alongside its file, folder, and search functions. Through it, an AI assistant can access two things: details of the current user and that user's authentication status. The server is a Claude marketplace plugin that connects assistants to a Kiteworks instance using the Model Context Protocol (MCP).